# Design note: a type's suffix does not tell the whole action

A tool that labels events from the Compliance API's `GET /v1/compliance/activities` feed might group them by the last word of the activity type. That shortcut mislabels several removals and pauses.

**Deletions can sit inside `_updated`.** Both `claude_code_user_memory_updated` and `claude_code_user_settings_updated` cover a user's synced Claude Code data on Anthropic servers being updated or deleted: private memory in the first case and settings in the second. Their siblings are `claude_code_user_plugins_updated`, for which plugins are installed and enabled, and `claude_code_user_marketplaces_updated`, for plugin marketplace selections.

**Archiving is named differently by object.** A Smart Report, the aggregate analysis of an organization's usage, has the dedicated type `claude_insights_report_archived`. Archiving hides the report from the organization's default report list, and it is done by an organization admin or by the delegate who ran the report, meaning a member allowed to run reports on a limited scope. A Claude Code Security scan project has its archiving and unarchiving recorded under `claude_code_security_scan_project_updated`, which also covers creation, migration to a new product experience and changes to the project's settings.

**Pausing a schedule differs from deleting it.** A user who pauses or unpauses a Claude Code Security project's scheduled scanning, or lifts a billing pause on the project, generates `claude_code_security_scan_project_updated`. Removing the recurring schedule is `claude_code_security_scan_schedule_deleted`, and setting or replacing it is `claude_code_security_scan_schedule_updated`.

The tool should therefore map each full type name to its own label. A view that explains why scheduled scans stopped needs both the project type and the schedule types in its `activity_types[]` filter.